`request-id` is one of two tracing values in the HTTP response headers from Claude in Microsoft Foundry. Its partner, `apim-request-id`, comes from Azure API Management. Give support both, so teams can find the request across Anthropic and Azure systems. The response body follows the standard Claude API response format and includes the `usage` object.